**Version requirement for `continuousAccessEvaluation`**

The `continuousAccessEvaluation` field controls how long the local Microsoft 365 connector's Microsoft Graph tokens live and how quickly they can be revoked. In Claude Desktop on 3P, it requires version 1.49585.0 or later. Versions before that ignore the field, whichever value it holds, and request standard one-hour tokens. On such a device, a revocation takes effect once the current token expires.